A Claude Code subagent placed in its own worktree begins already knowing that worktree's branch, status, and recent commits. The information is read once, at subagent startup, for subagents that aren't forks. Three situations leave it out: the agent is the built-in Explore or Plan, the work isn't in a Git repository, or the feature is switched off (the relevant setting is `includeGitInstructions`). Claude Code calls this piece of startup context the git status snapshot.